# Two independent gates between a plugin and a member

An organization-owned Claude Enterprise plugin reaches a member only when two separate checks allow it: the content scan of the served version and the installation setting that applies to that member. The Plugins API exposes both.

## The scan gate

This gate applies while content scanning is on in the organization's claude.ai settings. It is open when the served version's `content_scan` is `null` (never scanned) or `completed` with `pass` or `warn`. It is closed during `processing`, after `fail` or `unknown`, and for an `errored` scan whose `reason` is not `scan_unavailable`.

One state cannot be read as open or closed. For `status` `errored` with `reason` `scan_unavailable`, the response does not show whether the plugin is withheld. Asking the API to serve such a version triggers another check of the scan, and the new result decides the response: `503` if the result is still unavailable, `400 scan_failed` if the scan could not run.

## The installation gate

Passing the scan does not make a plugin available. A member in no group holding a setting gets the organization-wide value. A member in one or more groups holding a setting gets the most permissive of those values instead, even when it ranks below the organization-wide one.

## Both gates in one case

A reporting plugin's served version passed its scan, and its organization-wide value is `required` (installed, not removable). Members of the Pilot group still see it only as installable on request. The scan is not the cause: the Pilot group still holds `available` from the trial, and group settings replace the organization-wide value. Promotion from pilot to the whole organization takes two steps, setting the organization-wide value and then removing the group's setting, and the second was skipped.